A developer at a logistics company packs routing details into signed links and attaches twenty custom headers to each one. Claude refuses the request when her tool asks for a delivery photo, and a manifest is missing from a result that should return it.

Her connector, listed in Claude's Connectors Directory, transfers files with the experimental MCP extension File Uploads and Downloads (`io.modelcontextprotocol/files`). Each file has a target: an entry with the URL and headers for sending or fetching it. Targets have size limits.

The URL can be up to 8,192 bytes. A target can have up to 16 headers, with names up to 128 bytes and values up to 4,096 bytes.

Going over the URL limit or the header limits has the same results. For an upload, Claude refuses the upload request. For a download, Claude leaves the file out. She cuts the headers to 16 or fewer and shortens the URL.